# Before and after: four repairs to a Word-path draft

The `k12-lesson-differentiation` skill (anthropics/k12-teacher-skills) renders a teacher plan and three tier worksheets from `differentiation.json`. These repairs bring a draft of that file into line with the skill's Word-path rules.

**1. Typed bullets**

Before, a paragraph held points marked with • or - inside its `text` string. A paragraph collapses line breaks, so the points would run together on one line. After:

```json
{"type": "list", "items": ["…", "…"]}
```

**2. A bold paragraph serving as a title**

Section titles belong in heading blocks, `h2` or `h3`. The draft's scaffold prompt also had a short subheading for students, and that becomes an `h3` on its own line:

```json
{"type": "h3", "text": "…"}
```

**3. Three separate passages, one per tier**

Content that runs in parallel across tiers is gathered into a single `table`. Tiers form the columns, phases or features form the rows, and cells are trimmed to roughly 25 words at most:

```json
{"type": "table",
 "headers": ["…", "Below", "At", "Above"],
 "rows": [["…", "…", "…", "…"]]}
```

**4. Cramped answer rows**

The draft set `empty_row_height_pt` to a small value on a table where students write prose. Empty cells count as writing space, and the renderer already gives them a minimum height banded by grade. The field can be dropped, and if it is kept it should not go under about 70pt for prose rows:

```json
{"type": "table",
 "headers": ["…", "…"],
 "rows": [["", ""]],
 "empty_row_height_pt": 70}
```